**Alerts from one tmux window but not another**

Samuel, a DevOps consultant, runs tmux inside iTerm2 with iTerm2's alerts enabled. He wants a pop-up when Claude Code needs him, including from a session parked in a tmux window he rarely looks at.

For Claude Code inside tmux to send notifications to Ghostty, Kitty, or iTerm2, `~/.tmux.conf` must keep this line:

```bash
set -g allow-passthrough on
```

He applies it with `tmux source-file ~/.tmux.conf` and restarts Claude Code. With this configuration a visible pane sends notifications, and a pane in a window he isn't viewing sends none. Samuel therefore keeps the Claude Code pane in the window he has open.

Older software needs a different step. Before Claude Code v2.1.326, or inside tmux older than 3.3, which has no `allow-passthrough`, he sets `preferredNotifChannel` to `"iterm2"`, `"kitty"`, or `"ghostty"`. His value would be `"iterm2"`.